**The ordinary linking route for an AWS account, and its exception**

Most of the decision comes down to one check per AWS account that will send end-customer IDs with Claude requests on Amazon Bedrock. When the account wants neither zero data retention (ZDR) nor Enterprise Frontier Safeguards, create its user profile link yourself and then let your Anthropic account team know which accounts you linked; the place to do this is the Verification Portal. When it wants one of the two, ask the account team how to begin the link from AWS, which is always the required starting point.